**Decision guide: four ways to work with Claude and AWS**

Anthropic says that many companies choose among the ways to build with Claude on AWS by asking who will work with Claude, and that they also weigh whether AWS or Anthropic should operate the service. The guide below applies those questions to four options that Anthropic listed alongside its AWS re:Invent announcements.

**If developers are building products**

- Consider *Claude on Amazon Bedrock* when the company wants AWS as its data processor or wants inference kept in a supported geography. Developers build with Claude models through AWS's own service, and the option includes select models in AWS GovCloud (US).
- Consider *Claude Platform on AWS* when developers want the full Claude Platform. Anthropic operates it. New features and betas typically arrive on the same day as on the native Claude Platform.

**If employees are doing everyday work**

- *Claude Enterprise in AWS Marketplace* lets a company give employees Chat, Claude Cowork and Claude Code in a single seat, and it comes with enterprise admin controls.
- *Claude Desktop on Amazon Bedrock* has employees working in the Claude desktop app, which includes Chat, Claude Cowork and Claude Code. Their requests run through Amazon Bedrock in the company's own AWS account.

**If more than one description fits**

The options are not exclusive. Customers can combine them as their needs change, so a company with both developers and other employees is not limited to one entry on the list. To get started, Anthropic directs customers to their AWS or Anthropic account team.